**Server side of an MCP App: do I hand-write tool and resource metadata for each host I support?**

You don't. The MCP Apps SDK, which you use to build interactive UI that your MCP server renders inside a Claude conversation, provides two server helpers for this. Register your tools with `registerAppTool()` and your resources with `registerAppResource()`. Both helpers generate each host's metadata for you, so you register tools and resources once and the same registration serves Claude and the other hosts that support MCP Apps. One field still needs attention per host: `ui.domain`, the sandbox origin your app is served from, has a format that each host defines for itself.